A digital librarian at a regional museum is asked whether an add-on for Claude could help with the museum's image and video collection in Cloudinary. Before trying it, he wants to know which parts of the platform it actually reaches, since his work goes beyond storing files.

The Cloudinary plugin for Claude connects five MCP servers, which are the connections through which Claude works with Cloudinary. Each covers one area:

1. Asset management
2. Environment configuration
3. Structured metadata
4. AI-powered image and video analysis
5. Automated media workflows, called Mediaflows

He can check his duties against those five areas to judge the fit. Setup differs for one of them. After installing the plugin, a user authorizes via OAuth to connect a Cloudinary account, while the Mediaflows server requires manual API key setup.